**Which browser tools start disabled, and how to enable them**

Uploading files, reading the console, reading network activity and executing JavaScript are off by default in the Anthropic Python SDK's browser toolset (`browser_toolset_20260801`, used with `client.beta.messages`). The tools in question are `file_upload`, `read_console`, `read_network` and `javascript_exec`. You enable them, or disable others, with a dictionary that maps each tool name to `{"enabled": bool}`, passed as the `configs` option. Enabling JavaScript execution or file upload has a precondition: an approval callback must be supplied as `confirm`.

```py
browser = MyBrowser(  # your driver subclass
    backend,
    configs={"javascript_exec": {"enabled": True}},
    confirm=confirm,  # required for javascript_exec and file_upload
)
```